**An agency of about 1,000 marketers across four regions**

Roughly 1,000 strategists, media planners, data scientists and creative leads work at the media agency that Anthropic features in a Claude Cowork case study. They handle media and advertising campaigns for clients of mid-sized and enterprise scale in a range of industries, from offices in the US, UK, LATAM and APAC. That agency is Brainlabs.